**From nearly 10,000 to nearly 25,000 employees**

Growth from nearly 10,000 people with Claude assistants to nearly 25,000 describes a deployment that Anthropic documented in a customer case study. The starting point came in January 2026, when engineers, data scientists, analysts and product owners received the assistants, and the wider employee access followed later. The company behind this rollout is Travelers.